**My plan is to start the session first, see what the user wants, then hook up the matching memory store. Sound reasonable?**

That order won't work in Claude Managed Agents (beta), because a session can receive a memory store only when the session is created. A memory store is workspace-scoped memory that persists across sessions. Decide which store you need first, then include an entry for it in `resources[]` on the session-create request:

```json
{
  "resources": [
    {"type": "memory_store", "memory_store_id": "<your store ID>"}
  ]
}
```

If you learn later that a different store is needed, create a new session with that store in its `resources[]`. Check the store's state as well, since an archived memory store cannot be attached to a new session.